A freelance developer who maintains online shops switched off her last security scanner because it raised so many false alarms that she stopped reading them. Considering another for Claude Code, she wants to know what drives its findings and how noisy it claims to be.

The marketplace listing for the Semgrep plugin speaks to both points. It says that the analysis capabilities available to Claude, including static application security testing (SAST), software composition analysis (SCA) and secrets detection, are "all powered by Semgrep's extensive rule library with minimal false positives." A false positive is a warning about something that is not really a problem. The low-noise claim is the listing's own.

To see how it behaves on her shops, she can install the plugin and run `/semgrep-plugin:setup_semgrep_plugin`. Scans then run in the background on every code change.